**`/domains` and `/domains/{domain_id}` in the Claude Tag API**

`/domains` and `/domains/{domain_id}` are paths appended to a Bundle's URL in the Claude Tag API (beta, Claude Enterprise only):

```
https://api.anthropic.com/v1/organizations/claude_tag/bundles/{bundle_id}
```

They manage domain entries, the rules that allow or block requests. On `/domains`, `POST` adds an entry and returns it, while `GET` returns the Bundle's entries as a paginated list. On `/domains/{domain_id}`, `GET` returns that one entry, and `POST` updates it and returns it.